The `created_by` field records who made a plugin or plugin version in the Plugins API for Claude Enterprise organizations. When an API key did the creating, the field holds an `api_actor` with the key's `apikey_` ID, the same actor to which the Compliance API Activity Feed attributes that write. Code that reads the field has to allow for an empty value, because a plugin's `created_by` is `null` when no creator is recorded.